**Q: If my lead agent messages a helper that already finished, the message just queues up in its inbox, doesn't it? This is the Claude Cookbook latency team recipe.**

It doesn't queue. In the Python recipe "Multi-agent teams under latency pressure and budgets", the `Hub` (the run's shared in-memory state) delivers a message only to agents whose status is "active" or "waiting", because a finished agent reads nothing. `Hub.post` returns the recipients that actually received the message, so the caller can compare that list with the intended one.

```python
def post(self, sender: str, recipients: list[str], content: str) -> list[str]:
    delivered = []
    for rid in recipients:
        if self.status.get(rid) in ("active", "waiting"):  # a finished agent reads nothing
            self.inbox[rid].append({"from": sender, "content": content})
            self.event[rid].set()
            delivered.append(rid)
    return delivered
```